A freelance consultant is writing handover notes for a client whose AI agent connects to Amazon Web Services (AWS). She needs the exact names of everything the agent can invoke, so that the client recognises them later.

The connection is the AWS MCP Server, listed as "AWS MCP" in the Claude marketplace. It is a managed server that gives agents access to AWS through MCP, and it provides nine tools:

```
aws___call_aws
aws___get_presigned_url
aws___get_regional_availability
aws___get_tasks
aws___list_regions
aws___read_documentation
aws___retrieve_skill
aws___run_script
aws___search_documentation
```

Every name begins with `aws` followed by three underscores, a detail she should copy exactly. Her notes can add that agents search documentation and retrieve service information without authentication, while executing API calls, running sandboxed Python scripts and following curated skills require the user's existing IAM credentials.